**What did last month's Cowork work cost, request by request?**

Nadia runs operations at an architecture firm and estimates Cowork spending by asking project leads how much they used it. Cowork's monitoring feature replaces the guesswork. On Team and Enterprise plans, an admin enters an OpenTelemetry collector URL under **Organization settings > Data and privacy > Monitoring**. Sessions on a user's computer need Claude desktop app 1.1.4173 or later.

Cowork then logs an `api_request` event for each API request to Claude. Along with standard attributes such as `session.id`, it carries `event.timestamp` (ISO 8601), `event.sequence`, `model` (for example `claude-sonnet-5`), `cost_usd` (estimated cost in USD), `duration_ms` (request duration in milliseconds), token counts, and `speed`, which is `"fast"` or `"normal"`.

Nadia can sum `cost_usd` by model or by week. These values are approximations, and official figures come from the billing dashboard.